At a brewery, the office manager hands setup of a new batch-log summarizer to an intern, who signs in to Claude, sees nothing to select and clicks back to the app. The vendor's logs show a failure, and the onboarding email never said who should do this step.

The app uses linked billing (beta on Claude Platform), in which a person approves tying their Claude organization to the app. Approval is reserved for two roles in that organization: Admin and Billing. The intern holds neither role anywhere, so the approval page had no organization to offer. The button back to the app sent `error=access_denied`, together with the app's `state` value, to the redirect URI.

The vendor should name both roles in its onboarding text, then send a brewery employee who has one of them to approve with a new pushed authorization request.